**Q: I've just started sending a monthly marketing update to stakeholders and I'm not sure what to include. What does the marketing plugin's template cover?**

In Anthropic's marketing plugin, the performance-report skill (`/performance-report`) lays out the monthly marketing report as the standard stakeholder report, in seven parts:

1. An executive summary of 3-5 sentences.
2. A key metrics dashboard, as a table comparing each metric month over month (MoM) and against target.
3. A performance summary for each channel.
4. Campaign highlights and results.
5. What worked and what did not, with hypotheses.
6. Recommendations and priorities for next month.
7. Budget spend compared with plan.

Note that the fifth part asks for hypotheses alongside the outcomes, and the report closes on spending against the plan.